Given a category name such as `"knowledge"`, the Python tool library in Anthropic's agent-sdk-workshop records two things: which Agent SDK server holds that category's tools, and the full name of each tool. The pair is stored as a tuple, with the server first and the list of names second. The dict that maps category names to these tuples is `TOOL_CATALOG`.

```python
TOOL_CATALOG = {
    "knowledge": (
        knowledge_server,
        [
            "mcp__knowledge__search_knowledge_base",
            "mcp__knowledge__read_document",
        ],
    ),
    ...
}
```